Adaptive thinking is the thinking mode of Claude Opus 4.7. In this mode the model decides how much to think, and the effort parameter steers that decision. On the Claude API, effort defaults to `high` for Claude Opus 4.7. Extended thinking is a different mode: it is the manual approach based on `budget_tokens`, found on earlier models.